A job queue that sends many Claude API calls can decide when to slow down by reading each response. The number of requests it can still make before being rate limited is in `anthropic-ratelimit-requests-remaining`. The moment its request allowance is completely refilled, written in RFC 3339 format, is in `anthropic-ratelimit-requests-reset`. The largest number of requests permitted in any rate limit period is in `anthropic-ratelimit-requests-limit`.